While setting up a menu-translation tool for cruise ships, a developer hunts for the place to choose a bigger plan on the Claude API. She expects to pick a level the way she did with her hosting provider.

Claude API limits are defined by usage tier, and Anthropic places each organization on a tier automatically, based on its usage history and account standing. An organization can move to a higher tier over time as it uses the API. New organizations, and those with limited history, may begin in the Evaluation tier, below the standard limits.

The published limits are the standard ones for each tier. If the menu tool needs more before sailing season, her organization can request higher limits. Her current tier and limits appear on the Rate limits page of the Claude Console, at `platform.claude.com/spending/rate-limits`.